The content queue of a science-explainer newsletter mixes unrelated topics: one climate piece, one quantum computing piece, dozens more. Assuming a bulk job must share one prompt template, the developer has been submitting a separate job per topic.

That split is unnecessary with the Message Batches API. In the Anthropic Python SDK, each `Request` has its own `params` holding Messages API parameters such as `model`, `max_tokens` and `messages`, so unrelated prompts travel together in one call.

```python
message_batch = client.messages.batches.create(
    requests=[
        Request(
            custom_id="climate",
            params=MessageCreateParamsNonStreaming(
                model="claude-opus-5-6",
                max_tokens=16000,
                messages=[{"role": "user", "content": "Summarize climate change impacts"}]
            )
        ),
        Request(
            custom_id="quantum",
            params=MessageCreateParamsNonStreaming(
                model="claude-opus-5-6",
                max_tokens=16000,
                messages=[{"role": "user", "content": "Explain quantum computing basics"}]
            )
        ),
    ]
)
```

The newsletter then has a single batch ID to poll for the whole queue.